**Q: I assumed that when an MCP tool parameter gets mirrored into an HTTP header, the header is just named after the parameter. Right?**

No. In SEP-2243 (created 2026-02-04, Final), the Model Context Protocol design for headers on the Streamable HTTP transport, the `x-mcp-header` schema extension that marks a parameter for mirroring carries an explicit name value. The header name is not derived from the parameter name, for three reasons. Header names are case-insensitive, while JSON Schema property names are case-sensitive. Header names are restricted to ASCII, while tool parameter names may contain arbitrary Unicode. An explicit name also removes the need for a complex scheme that builds header names out of nested properties. The SEP records the accepted design; the current MCP specification is authoritative.